Beatriz starts a long rendering job through an MCP (Model Context Protocol) client, closes her laptop, and hopes to be told when it finishes. Her developer read about an `mcp.task.updated` event and tried to subscribe to it.

That event type is not a defined feature. SEP-3415, the MCP Events extension proposal created 2026-10-05, raises `mcp.task.updated` (arguments `{taskId}`) only as an open question. The same holds for `mcp.resource.updated` (arguments `{uri}`) and the `mcp.{tools,resources,prompts}.list_changed` types. Even reserving an `mcp.*` event-name prefix was left undecided.

According to the SEP, clients learn of task state transitions in two ways: by polling `tasks/get`, or through `notifications/tasks` on a live `subscriptions/listen` stream. A closed laptop holds no live stream, so the developer should have the client poll `tasks/get` once Beatriz is back online.